**Can I delete old Claude Desktop SSH programs right after installing new ones?**

*We preinstall the remote server and Claude Code on our hosts for Claude Desktop SSH remote sessions. I put the new release in this morning, so the previous one is safe to wipe now, right?*

Not yet. Installing the new release isn't the test. The old versions in `/usr/libexec/claude-desktop-ssh` should stay until two things are both true: every Claude Desktop device has updated, and nothing on the host still runs from the old files. Devices that haven't updated still need the older programs. To see whether the second condition is met, run this as root on the host and look for paths to the old files:

```bash
ls -l /proc/[0-9]*/exe 2>/dev/null | grep /usr/libexec/claude-desktop-ssh/
```